A solutions architect is briefing a client on where Anthropic's agent service can run. The client has heard three different answers and wants to know which is right.

All three are, because Claude Managed Agents gained hosting options in stages. Anthropic first launched it as a hosted service on the Claude Platform, where Anthropic runs the infrastructure. It then added self-hosted sandboxes for teams who needed their code to stay in their own environment; a sandbox is the place where the agent's code runs. Self-hosting of the whole service followed in November 2026, announced on November 12 as a private beta.

The architect can therefore present three arrangements: Anthropic hosts everything, the client hosts just the sandbox, or the client hosts the whole service. Access to the third is requested through an Anthropic account team.